Knowing what should happen in an operation and actually making it happen are two different things, and closing the gap between them was the stated goal of one company building agents on Claude. Its co-founder and CPTO said the ambition covered every transaction, every supplier and every system. The speaker was Marek Paris, and the company is Duvo, whose agents handle procurement, supply chain and category management for large retail and consumer packaged goods businesses, as described in an Anthropic customer case study.